# Which MCP activity type answers your question?

The Claude Compliance API lists activities at GET `/v1/compliance/activities`, and the `activity_types[]` query parameter filters them by type. Three MCP types have similar names and answer different questions. Two concern enterprise managed authorization (auto-connect), in which members are authorized to an MCP server with an identity assertion issued on their behalf.

**"Was this server's configuration edited?"** Use `mcp_server_updated`. The `McpServerUpdated` object records that an MCP server's configuration was updated.

**"Did the auto-connect settings change?"** Use `mcp_server_managed_auth_updated`. It is recorded when managed authorization settings are set, changed or cleared, and that includes settings supplied while the server was being added or edited. `mcp_server_id` and `mcp_server_name` identify the server.

**"Who issues the identity assertions for this server?"** The same activity answers this in `managed_auth_mode`. The value "claude" stands for Claude-issued auth, and "sso" stands for IdP-managed auth, where the organization's identity provider is the issuer. A mode value does not prove that auto-connect is on, because it is recorded whenever settings exist, enabled or not. It is null when the change leaves the server without managed authorization settings.

**"Did a member actually get a token?"** Use `mcp_server_managed_auth_token_exchanged`. Its optional `outcome` reads "success" or, for a rejected exchange, "failure". Its `mcp_server_name` is optional and reflects the display name at the moment of the exchange, when available. It does not give an exact count of failed attempts, since repeated failures with one cause may be reported once until the cause changes.

A request for settings changes alone looks like this:

```
GET /v1/compliance/activities?activity_types[]=mcp_server_managed_auth_updated
```

`activity_types[]` cannot be combined with `exclude_activity_types[]`. Keep paging until `has_more` is `false`, even when a page holds fewer than `limit` activities.